**Q: We reach Claude through Google Cloud today, and another team uses Microsoft Foundry. I assumed thinking was only fully released on Anthropic's own API. True?**

That assumption is wrong. Thinking, the work that Claude does before it answers, is stable on all of these platforms:

- Claude API
- Amazon Bedrock
- Amazon Bedrock (bedrock-runtime)
- Claude Platform on AWS
- Claude Models on Google Cloud (Anthropic managed)
- Claude Models on Google Cloud (Google managed)
- Microsoft Foundry

Both teams are covered. On Google Cloud, the status is stable whether you use the Anthropic managed or the Google managed offering.